Roughly 20-25 pages of documentation, plus supporting materials, is what a researcher holds after finishing the complete problem selection workflow in Anthropic's bio-research plugin. The longest core file is `08_Integrated_Plan.pdf` at 4-6 pages, followed by `06_Adversity_Playbook.pdf` at 2-3. Four files run 2 pages each: `01_Problem_Ideation.pdf`, `02_Risk_Assessment.pdf`, `03_Impact_Assessment.pdf` and `04_Parameter_Strategy.pdf`. Both `05_Decision_Tree.pdf` and `07_Problem_Inversion.pdf` run 1-2 pages. Each file's number matches the skill that produces it. This package is defined by Skill 9, the Meta-Framework of the scientific-problem-selection skill in the knowledge-work-plugins repository.